`CreateAccountTelemetryDestination` and `UpdateAccountTelemetryDestination` are account-scoped IAM actions on Claude Platform on AWS, so a statement granting them uses `Resource: "*"` and a workspace ARN has no effect. The first authorizes `POST /v1/organizations/telemetry_destinations`, and the second authorizes `POST /v1/organizations/telemetry_destinations/{id}`. A destination can export telemetry from every workspace in the organization, in every region. Grant these two `aws-external-anthropic` actions only to principals trusted with all of that telemetry.